An empty `tunnel.id` in Anthropic's MCP tunnel Helm chart (research preview on Claude Platform) tells the setup component, which runs with programmatic access, to create the tunnel during install. The component then writes the new tunnel's ID and domain into the `mcp-tunnel` Secret. When it runs again for an upgrade or a token rotation, it picks up the ID from that Secret and never creates a second tunnel. Filling in the key attaches the release to an existing Console tunnel instead.

```yaml
tunnel:
  id: ""
```